A help desk technician has rolled a Claude Code policy file out to every laptop at an e-commerce company. Then a developer starts a session in the cloud from Claude Desktop, and none of the file's rules appear to apply to it.

The laptop isn't where that work runs. Cloud sessions started from Claude Desktop run on Anthropic-managed VMs, so managed settings files deployed to devices don't reach them. What cloud sessions receive is server-managed settings, which an organization on a Team or Enterprise plan pushes remotely through the admin console.

The technician's fix is to have the rules set in the admin console so that cloud sessions get them. One exception matters if the company runs its own infrastructure: sessions routed to a self-hosted environment also read the managed settings file in the runner image. The admin console's **Cloud sessions** setting can also disable cloud sessions for the organization.